**`BetaOrganizationRole`**

`BetaOrganizationRole` is a type in the beta Organization API of the Claude API that represents a role in an organization. It takes one of nine string values:

- `"admin"`
- `"billing"`
- `"claude_code_user"`
- `"developer"`
- `"managed"`
- `"membership_admin"`
- `"owner"`
- `"primary_owner"`
- `"user"`

The values are written in lowercase, and those made of several words, such as `"primary_owner"`, join them with underscores.